Darius hardened his team's dev server last year, turning off file transfer on the SSH server and giving each account a menu-style login shell. Now a colleague wants Claude to work on a repository that lives there, and asks whether being able to log in is enough.

Logging in is only part of it. A Claude Desktop SSH session, where Claude Code runs on the remote machine while the user works in Desktop on their own computer, needs two things that Darius may have removed. The SSH server must have SFTP enabled. In addition, the shell set for the colleague's account has to run commands sent over SSH. Before she adds the connection in Desktop's **Code** tab, Darius turns SFTP back on and gives her account a shell that executes commands passed to it over SSH.